A freelance developer is writing a one-click email task for a client. Most of the time the look-back period should be four weeks, but now and then the client wants eight. He doesn't want the number to be mandatory.

In the email-agent demo (anthropics/claude-agent-sdk-demos), such tasks are actions, built from TypeScript templates that export a `config` with a `parameterSchema` and an async `handler`. The example templates make a parameter optional in two places. The schema gives it a `default` and leaves `required` empty, and the handler repeats the same default when it destructures `params`. The CEO summary template shows the pair:

```typescript
parameterSchema: {
  type: "object",
  properties: {
    weeksBack: {
      type: "number",
      description: "Number of weeks to look back (default: 4)",
      default: 4
    }
  },
  required: []
}

// in the handler
const { weeksBack = 4 } = params;
```

The urgent-support template does the same with `hoursBack` and 24.